**I just want "any valid JSON" back from Claude via the OpenAI SDK, without writing a schema. What `response_format` options do I have?**

Only one. Anthropic's OpenAI SDK compatibility layer accepts `response_format` solely as `json_schema` with `strict: true`, so using that field means defining a schema for the output you want.

The two other types fail outright. Setting `json_object`, the schema-free option you're describing, gets a 400 error, and so does setting `text`. If you're porting code that uses either of those values, change it before running your comparison: for JSON output, describe the keys and values in a schema, send it as `json_schema`, and set `strict: true`.